Action-triggering instructions are prompt lines that cause a Claude-powered app to do additional work, and they are the most expensive prompt patterns measured. "Verify twice" added 48% to per-case cost through duplicate lookups and re-deliberation. "Be maximally thorough" added 39% by prompting unneeded tool calls. Both figures come from benchmark eval measurements and indicate the likely shape of the effect, so a developer should re-measure on the app's own eval.